**Q: We're a SaaS company with separate infrastructure per customer, and our MCP tools take a tenant ID. How could requests reach the right backend?**

Expose the tenant ID as a header. The Model Context Protocol proposal SEP-2243 (created 2026-02-04, status Final) has a multi-tenant example for the Streamable HTTP transport. Its `query_analytics` tool marks the `tenant_id` string parameter with `x-mcp-header`, the annotation that tells clients to mirror a value into an HTTP header:

```json
"tenant_id": {
  "type": "string",
  "description": "The tenant identifier",
  "x-mcp-header": "TenantId"
}
```

A call for tenant `acme-corp` then carries `Mcp-Param-TenantId: acme-corp`, and the platform can use it to route the request to tenant-specific infrastructure. Before building on this, check the current MCP specification for changes after finalization.